**Our company has a spending commitment with Anthropic. My understanding is that we can put the whole commitment toward third-party products in Claude Marketplace. Correct?**

That overstates what Anthropic announced. Anthropic's wording for Claude Marketplace is that you can use "a portion of your committed Anthropic spend" on agents and products, so the offer covers part of the commitment. The spend applies to agents and products from companies like CrowdStrike, Cursor, Harvey, and Snowflake. Anthropic named those four companies as examples. Claude-powered agents and products form one of the three categories in Claude Marketplace, alongside connectors and plugins, and service partners.